"How legal teams can get started with Claude" is a webinar that Anthropic offers on demand. It runs 45 minutes, and its featured speaker is Robert Mahari, Head of Claude for Legal at Anthropic. During the session, Mahari shows how Claude supports legal work, covering tasks from contract review to research and drafting.